**Mounted the wrong GitHub repository?**

Suppose a session was started against `https://github.com/org/frontend` and the bug turns out to live in `https://github.com/org/backend`. The existing session cannot be repointed, since Claude Managed Agents keeps a mounted repository attached until the session's lifetime ends. The fix is a fresh session whose `resources` array names the backend repository, or both repositories. GitHub repositories are cached, so a later session that reuses the same repository starts faster. GitHub access is in beta under the `managed-agents-2026-04-01` header.